"Automatically approve" mode changes how Claude handles the Microsoft 365 connector's actions that normally need confirmation: sending or forwarding email, sending Teams messages, creating, changing, deleting or responding to calendar events, and setting an automatic reply. In this mode those actions can run without asking the user. Two things stop that: an automated check that flags the action as risky, or an organization that requires approval. The check can miss risky actions. A user who wants to approve each one can use Manual, or set the tool's permission to "Always ask" if that option is available.